A new infrastructure hire at a bakery chain finds that a Bundle is already attached to the store managers' Slack channel, but nothing in the Terraform configuration tracks it. He wants to bring the attachment under management as it stands. The Anthropic Terraform provider supports import for `anthropic_beta_claude_tag_bundle_target`, the resource for a Bundle Target, which is one Bundle attached to one Slack channel or workspace.

The import ID has two parts joined by a slash, in the form `<bundle_id>/<target_id>`. With the `terraform import` command it looks like this:

```shell
terraform import anthropic_beta_claude_tag_bundle_target.example_beta_claude_tag_bundle_target '<bundle_id>/<target_id>'
```

He replaces both placeholders with his real values and uses the address of his own resource block in place of the example name.